**Five of us contributed skills to our shared Cowork plugin. Can we just maintain it collectively?**

Name one owner instead. Every shared Claude Cowork plugin should have a single named person responsible for it, however many people contributed skills. That owner has three jobs:

- Review changes to the plugin.
- Run the evals after edits.
- Decide when to update or retire the plugin.

Having one owner is among the habits that keep a shared plugin from quietly going stale. It also matters because teammates can't edit a plugin distributed through the company's private marketplace (the admin-managed catalog of approved plugins). Their updates come only from whoever maintains it.